The Claude marketplace listing for the Deepline plugin, a tool for prospecting and go-to-market automation, carries two cautions. The first reads: "Plan comparisons may promote Deepline's paid plans." The second concerns outreach and states that the unsubscribe rules of the user's own sending platform apply to it.